An e-commerce manager sees orders climbing, yet returns and support calls are climbing too, and she asks whether every purchase is really a win. Justin Wexler, President of Netomi, argues that sometimes a sale is a bad thing, though he admits this might seem counterintuitive. In his words: "You win the moment, but if the customer returns the product and calls support, they might swear off the whole brand." He made the point while describing ADX, Netomi's Agentic Digital Experience product, which adapts a brand's site to each customer and weighs competing priorities across marketing, commerce, and service. Wexler says digital teams can now direct how the enterprise's collective judgment shapes millions of individual customer relationships, with customer lifetime value as the main objective.